A holding company's IT director manages three separate Claude Platform organizations, one for each subsidiary. She arranged for Anthropic not to store inputs and outputs for the first one and assumed the other two had inherited the same treatment.

That assumption is unsafe. The arrangement is zero data retention (ZDR), and Anthropic reviews and applies ZDR requests on a per-organization basis. Approval for one organization is not approval for the company as a whole. A customer with multiple organizations should make sure Anthropic's Sales Team knows about all of them, so each can be considered. To see where things currently stand, a Claude Platform user on each account can open Settings > Privacy Controls > Data retention period, which confirms whether ZDR is applied there.